**Does a cached Claude system prompt have to be a list?**

Not when the caching instruction is given at the top level. A plain Python string is a valid `system` value in a cached request to `claude-opus-5-6`, as below. The list form of `system` belongs to manual cache control, where a block needs its own marker. The string form shown here relies on automatic caching, which the Claude API recommends.

```python
import anthropic

client = anthropic.Anthropic()
SYSTEM_PROMPT = "You are an expert on this large document..."

response = client.messages.create(
    model="claude-opus-5-6",
    max_tokens=16000,
    cache_control={"type": "ephemeral"},
    system=SYSTEM_PROMPT,
    messages=[{"role": "user", "content": "Summarize the key points"}]
)
```